**We run WorkOS Standalone MCP Auth. I assumed Cross App Access would work there once we rewrote some server code. Right?**

Both assumptions need correcting. Cross App Access is not supported with Standalone MCP Auth. And where it is supported, in WorkOS AuthKit, no server code changes are needed once WorkOS has enabled it.

WorkOS AuthKit accepts ID-JAGs (Identity Assertion JWT Authorization Grants, issued by an enterprise identity provider) for the MCP Enterprise-Managed Authorization extension. This support is in early access. WorkOS enables Cross App Access per environment on request, so each environment that needs it has to be requested. AuthKit's documented role is accepting ID-JAGs as the MCP server's authorization server; issuing isn't recorded for it.